A two-person startup is picking a language for an agent built on the Claude Agent SDK. Sam prefers Python, Noor prefers TypeScript, and they need to know whether the choice limits the moments at which their own code can step into the agent's run.

Those moments are hook events, the points in the agent loop where a callback fires. Both SDKs support the commonly used set: `PreToolUse`, `PostToolUse`, `UserPromptSubmit`, `Stop`, `SubagentStart`, `SubagentStop` and `PreCompact`. If the product only has to check tool calls, add context to prompts, track subagents, act before compaction or react when the agent finishes, either language covers it. The difference lies beyond that list: the TypeScript SDK includes additional hook events that Python does not yet support. Before settling on Python, Sam should confirm that any other event they need is available there.